Sofia, a front-end designer, finds that the stock colors of Claude Code clash with her terminal. She wants one look for daytime and another for evenings, and she would like to pass her favorite to the rest of her agency without everyone rebuilding it.

Since version 2.1.118, Claude Code supports named custom themes, and there are three routes to them. The `/theme` command lets a user create named themes and switch between them. A user who prefers files can hand-edit the JSON files in `~/.claude/themes/`. Plugins can also ship themes through a `themes/` directory.

Sofia creates her day and evening themes from `/theme` and fine-tunes them in `~/.claude/themes/`. To share one with the agency, she places it in the `themes/` directory of a plugin that her colleagues install.